After revising the eligibility rules in a trial protocol, a medical writer needed a quick way to show reviewers what was different from the last draft and why. FDA-Clinical-Protocol-Template.md, an asset of the clinical-trial-protocol skill in Anthropic's anthropics/healthcare repository, builds this into the title page. Right after the version number and date comes a table headed "Summary of Changes from Previous Version":

```
| Affected Section(s) | Summary of Revisions Made | Rationale |
|---|---|---|
| | | |
```

The three columns answer three questions: which part of the protocol changed, what the revision was, and the reason for it. For her edit, the writer would list 5.1 Inclusion Criteria under Affected Section(s), describe the new wording under Summary of Revisions Made, and explain the reason under Rationale. The table sits just before the table of contents.